**If the API rejects my message thread request with a thread error code, do I lose tokens or break the thread?**

No on both counts. Message threads, a beta Messages API feature (header `message-threads-2026-08-12`), keep a conversation on the server so that later turns send only new messages. The thread errors that carry an `error_code` come back before the model runs. Nothing is consumed in tokens, and both the thread and its expiry time stay as they were.

Read the code from `error.details.error_code`. The broader `error.type` is `not_found_error` for the 404 (`thread_not_found`) and `invalid_request_error` for the 400s: `thread_fingerprint_mismatch`, `thread_already_continued`, `thread_continue_in_flight` and `thread_unsupported_request`. Because four codes share one type, branch on `error_code` to choose a recovery step.